Search Quality Rater is a plugin listed in the Claude plugin marketplace at claude.com/marketplace/plugins/search-quality-rater. It was made by Devkind, and its listing carries the label "Anthropic verified". The plugin evaluates content, and the standard it applies is Google's Search Quality Rater Guidelines, the document whose title the plugin's own name echoes.